**Q: If I put `"type": "python"` under `server` in my MCPB manifest, that's what makes the host start Python, yes?**

A: No. In the manifest of an MCPB (a local MCP server bundled with its runtime), `server.type` accepts `node`, `python` or `binary`, but the build-mcpb skill in Anthropic's mcp-server-dev plugin describes it as informational. The actual launch comes from `server.mcp_config`, which holds the command to spawn. In the skill's Node example, the process that starts is decided by `command` and `args`, not by `type`:

```json
"server": {
  "type": "node",
  "entry_point": "server/index.js",
  "mcp_config": {
    "command": "node",
    "args": ["${__dirname}/server/index.js"]
  }
}
```